Consider a member with the ID `user_01AbCdEfGhIjKlMnOpQrSt` who belongs to two Claude Enterprise organizations and has OAuth tokens for each. That ID is valid in both, yet a sign-out sent with the first organization's key leaves the second organization's tokens working. Ending those takes another request, authenticated with the second organization's key. Even then, any OAuth token issued to the person's account instead of an organization keeps working. These limits apply to the Admin API's beta member sign-out, `POST /v1/organizations/users/{user_id}/sign_out`.